**Open links in built-in browser (Claude Desktop)**

**Open links in built-in browser** is the option that changes where external links from the chat in Claude Desktop's Code tab open: in the Browser pane, which is Desktop's tabbed browser, or in your default browser. You first make that choice in a dialog that appears the first time you click an external link in the chat. The option is in the Browser pane's **⋯** menu; if it's missing there, open **More settings** in the same menu. To send a link straight to your default browser, **Cmd**-click it on macOS or **Ctrl**-click it on Windows.